Before Terraform can manage Claude Tag, whose API is in beta and restricted to Claude Enterprise organizations, two things have to match: the organization named in the Anthropic provider block and the organization that owns your Enterprise Admin API key. A mismatch halts the provider, a safeguard called the organization pin. To find the ID, make the Enterprise organization active in claude.ai and open the Account settings page (**Settings > Account**). Copy the ID listed there into the provider's `organization_id` argument.